**What does the typescript-lsp plugin do in Claude Code?**

The typescript-lsp plugin is a TypeScript/JavaScript language server plugin for Claude Code. A language server is a program that supplies code intelligence for a programming language, and the features that this plugin's README names include go-to-definition, find references, and error checking. The plugin lives in the `plugins` folder of Anthropic's `claude-plugins-official` GitHub repository, at `plugins/typescript-lsp`. That folder holds the internal plugins developed and maintained by Anthropic, while third-party plugins added in the past sit in a separate `external_plugins` folder of the same repository.